**First week with the Python SDK. I have an `agent` object from creating a Claude Managed Agents agent. Which method edits it, and where does the ID go?**

Use `client.beta.agents.update()`, part of the Claude Managed Agents beta. The agent ID is the first argument, followed by the fields you want to change:

```python
updated_agent = client.beta.agents.update(
    agent.id,
    version=agent.version,
    system="You are a helpful coding agent. Always write tests.",
)

print(f"New version: {updated_agent.version}")
```

Because this call passes `version`, it applies only if the agent is still at that version. The returned object's `version` attribute holds the new version number. Dropping the argument makes the update apply whatever the agent's current version is:

```python
unconditional_agent = client.beta.agents.update(
    agent.id,
    description="Writes and reviews code.",
)
```